# Comparison: adaptive thinking across the three AWS routes

Adaptive thinking, where Claude decides per request whether and how long to reason, is available through three AWS offerings. Each has its own model list.

| Model family | Amazon Bedrock | Amazon Bedrock (bedrock-runtime) | Claude Platform on AWS |
| --- | --- | --- | --- |
| Claude Fable | 5.1, 5 | 5.2, 5.1, 5 | 5.2, 5.1, 5 |
| Claude Mythos | 5.1, 5 | 5.2, 5.1 | None listed |
| Claude Opus | 5.5, 5, 4.8, 4.7 | 5.6, 5.5, 5, 4.8, 4.7, 4.6 | 5.6, 5.5, 5, 4.8, 4.7, 4.6 |
| Claude Sonnet | 5.5, 5 | 5.6, 5.5, 5, 4.6 | 5.6, 5.5, 5, 4.6 |
| Claude Haiku | 5.5 | 5.5 | 5.5 |
| APIs | Messages API | Messages API | Messages API and Managed Agents |

The two Bedrock routes differ in both directions. Only bedrock-runtime lists Claude Fable 5.2, Mythos 5.2, Opus 5.6, Opus 4.6, Sonnet 5.6, and Sonnet 4.6. Claude Mythos 5 goes the other way: Amazon Bedrock lists it and bedrock-runtime doesn't.

Claude Platform on AWS matches bedrock-runtime for the Fable, Opus, Sonnet, and Haiku families, but its list has no Mythos model. It is also the only one of the three with adaptive thinking in Managed Agents, and its model list is the same for both APIs. In Managed Agents, adaptive thinking is always on.